A conversation with Claude doesn't have to keep one effort level from beginning to end. When a developer using the Claude Messages API wants to switch levels after some turns have already happened, the change travels on a mid-conversation system message, meaning an entry in `messages` whose role is `"system"`. The field to set on that message is `output_config.effort`. This beta capability is called per-message effort.